# One tool's life, message by message

This timeline follows a custom tool named `db_query` through a conversation with `claude-opus-5-6` on the Claude Messages API. Every request sends the beta header `inline-tools-2026-09-15`, and `tools` holds one non-deferred tool, `get_weather`, that never changes.

**Birth.** After the first user turn, the client appends this message:

```json
{
  "role": "system",
  "content": [
    {
      "type": "tool_addition",
      "tool": {
        "type": "tool_definition",
        "definition": {
          "name": "db_query",
          "description": "Run a read-only SQL query against the analytics database.",
          "input_schema": {
            "type": "object",
            "properties": { "sql": { "type": "string" } },
            "required": ["sql"]
          }
        }
      }
    }
  ]
}
```

Nothing ahead of it was edited, so the cached prefix is still read and only this message is fresh input. Had `tools` lacked a non-deferred entry, this first definition would have cost one full cache miss.

**Use.** From here on, `db_query` is as callable as `get_weather`. A response can contain a `tool_use` block with an `id` such as `toolu_01A09q90qw90lq917835lq9`, `"name": "db_query"` and an `input` object holding `sql`.

**Repetition.** A retry sends the same definition a second time. An identical copy has no effect.

**Revision.** The client later needs a `limit` property, so it appends a definition with the same name and a larger `input_schema`. The new version takes the old one's place from that position forward.

**Retirement.** Removal names the tool instead of restating it:

```json
{
  "role": "system",
  "content": [
    {
      "type": "tool_removal",
      "tool": { "type": "tool_reference", "name": "db_query" }
    }
  ]
}
```

**Return.** The removal isn't final. A later `tool_addition` can bring `db_query` back, either by re-offering it or by defining it anew.